A team lead named Oksana notices that the Claude Code sessions on her team's laptops pass notes to one another. She wants less of that but isn't sure what can be limited.

The behavior is cross-session messaging, in which Claude sends text from one Claude Code session to another with the `SendMessage` tool. Claude Code offers three ways to restrict it:

- **Approval first**: set `isolatePeerMachines` to `true` to require approval before `SendMessage` reaches a cloud session or a Remote Control session on another machine.
- **Refuse incoming messages**: set `crossSessionInbound` to `refuse`.
- **Remove the tool**: add permission deny rules naming `SendMessage` and `ListAgents`. Denying `SendMessage` also removes messaging to subagents and agent-team teammates.

Oksana is comfortable with local messages and wants a check only on messages that leave a laptop, so she chooses `isolatePeerMachines`.